Under Enterprise Frontier Safeguards (EFS) for customers, in beta, Sealed Safety Data is what gets stored for a customer: encrypted copies of prompts and responses. Related metadata travels with it. The destination is a bucket, and there are two possible holders of that bucket, either your company, which serves Claude to the customer, or the customer itself.